**Q: How do I control where developers get Claude Code plugins from? I'm also wondering whether they can bypass me by loading one from the command line.**

Plugin marketplace control in Claude Code managed settings addresses both questions, using these keys:

- `strictKnownMarketplaces` and `blockedMarketplaces` restrict which marketplace sources users can add and install plugins from.
- `disableSideloadFlags` rejects the CLI flags that sideload plugins, agents, and MCP servers for a single run, which answers your command-line concern.
- `disableCommandPluginSources` blocks `command` plugin sources.
- `pluginSuggestionMarketplaces` is an allowlist of the marketplaces whose plugins can be suggested in the terminal.

Since these are managed settings, they act as organization policy that takes precedence over local developer configuration.